A developer for a dental clinic is writing appointment reminders. He finds a call described as creating an email and is unsure whether it is the one meant for getting the reminder out to a patient.

The Zoom Mail API has a separate send endpoint. The partner-built Zoom plugin for Claude shows this in `references/mail.md`, the Mail reference of its `rest-api` skill (repository `anthropics/knowledge-work-plugins`):

```
GET  /emails/mailboxes/{email}/messages       list_emails
POST /emails/mailboxes/{email}/messages       create_email
POST /emails/mailboxes/{email}/messages/send  send_email
```

GET on `/messages` lists emails from the mailbox. POST on the same path is `create_email`, summarized as "Create a new email." The operation summarized as "Send out an email" is `send_email`, a POST to `/emails/mailboxes/{email}/messages/send`. For the reminders, he uses `send_email`.